**Q: Got `chatbot.py` and `config.py` done from Anthropic's customer support agent guide. What goes in the entry file and how do I start it?**

Create `app.py`, the Python Streamlit front end. It needs three imports: Streamlit under the alias `st`, the `ChatBot` class that wraps the Anthropic SDK calls, and the `TASK_SPECIFIC_INSTRUCTIONS` prompt text. A `main()` function then sets up the chat interface. The skeleton, with the chat logic omitted, looks like this:

```python
import streamlit as st
from chatbot import ChatBot
from config import TASK_SPECIFIC_INSTRUCTIONS


def main():
    st.title("Chat with Eva, Acme Insurance Company's Assistant🤖")
    # session state, message display and chat input go here


if __name__ == "__main__":
    main()
```

Launch the app through the Streamlit command:

```bash
streamlit run app.py
```